**Engineering checklist before building on Linked billing**

Linked billing lets a customer's Claude organization pay for your app's Claude API usage. Check each item before committing to a design.

- [ ] **The team accepts beta status.** Claude Platform OAuth is a Beta Service, meaning prerelease software. Its endpoints, parameters and behavior can change, and it might not be suitable for production use.
- [ ] **The beta header is sent where required.** Claude API requests that include `billing_policy` need `user-profiles-billing-2026-10-01`. Other requests don't.
- [ ] **Every model the app calls is supported.** The supported IDs are claude-fable-5-2, claude-fable-5-1, claude-fable-5, claude-mythos-5-2, claude-mythos-5-1, claude-mythos-5, claude-mythos-preview, claude-opus-5-6, claude-opus-5-5, claude-opus-5, claude-opus-4-8, claude-opus-4-7, claude-opus-4-6, claude-opus-4-5-20251101, claude-sonnet-5-6, claude-sonnet-5-5, claude-sonnet-5, claude-sonnet-4-6, claude-haiku-5-5 and claude-haiku-4-5-20251001.
- [ ] **The design allows for actions outside your product.** Customers approve the app, set its spend cap (a monthly dollar limit) and unlink it on Anthropic's pages. Once linked, they adjust the cap or unlink at https://platform.claude.com/keys/linked-platforms, so plan for changes that your app can't see.
- [ ] **The return page tells the customer the result.** The final approval screen shows what the app can do, cap included. When the person clicks **Link and authorize**, the browser goes straight back to your app, and Anthropic shows no confirmation screen in between.
- [ ] **`access_denied` gets neutral wording.** Your app receives this error when the browser returns after a click on **Cancel**, which leaves no connection behind. It receives the same error when a person who had no linkable organization goes back, and there are further causes. A message such as "You canceled" would sometimes be wrong.